**Q: Which color formula does the Zoom plugin's Windows sample use to turn YUV values into RGB? I'd like the exact coefficients.**

The Zoom plugin for Claude, in Anthropic's knowledge-work-plugins repository, uses an ITU-R BT.601 conversion done in integer arithmetic for YUV420 frames from the Zoom Video SDK. It first offsets a pixel's three samples, subtracting 16 from Y and 128 from each of U and V, and names the results C, D and E. Red uses the coefficients 298 and 409, green uses 298, 100 and 208, and blue uses 298 and 516. Every channel adds 128 and is then shifted right by 8 bits.

```cpp
int C = Y - 16;
int D = U - 128;
int E = V - 128;

int R = (298 * C + 409 * E + 128) >> 8;
int G = (298 * C - 100 * D - 208 * E + 128) >> 8;
int B = (298 * C + 516 * D + 128) >> 8;
```